A Discord vote of 8 Yes, 0 No and 0 Absent accepted a Model Context Protocol (MCP) process proposal on 2025-11-28, eight days after its creation on 2025-11-20. That proposal is SEP-1850, "PR-Based SEP Workflow" (an SEP is a numbered MCP proposal), and its type is Process. Readers who need today's rules should consult the current specification and its changelog instead, because SEP-1850 reached Final status, is kept only as a record of what was accepted, and does not track later changes to the protocol.